**Q: I assume the first run of the speed-to-lead skill in Anthropic's Small Business plugin starts with an intake questionnaire about my ideal customer. Correct?**

No. When no qualification criteria exist yet, the skill tells Claude not to start with a questionnaire. Claude is to derive a draft from evidence, namely closed-won deals in HubSpot and paying customers in QuickBooks, then show it to you and ask for one correction pass. The skill's sample draft reads:

```
From your last 40 closed deals, it looks like you take on:
  Commercial, 3+ buildings, within 30 miles, jobs over about USD 2,000.
  Residential emergency calls you take but they rarely repeat.

Anything I've got wrong?
```

The skill describes the setup as "One question, one answer, done."